**A pairing session: the first call to Claude Models on Google Cloud (Anthropic managed)**

Priya had used the Claude API before. Tomás had set up the team's Google Cloud project.

*Priya:* I opened the Claude Console to make a key and found no way to do it.

*Tomás:* This offering doesn't use API keys. Setup created a separate Anthropic organization for our project, and the Claude Console won't create keys for it. Exporting your old key won't help either, because the SDK client for this offering pays no attention to `ANTHROPIC_API_KEY` or `ANTHROPIC_AUTH_TOKEN`.

*Priya:* Then what proves who I am?

*Tomás:* A Google OAuth 2.0 access token. Its scope is `https://www.googleapis.com/auth/cloud-platform`, and every request carries it in an `Authorization: Bearer` header. The SDK client gets it from Application Default Credentials, or ADC. On your laptop, sign in and then check that ADC works:

```bash
gcloud auth application-default login
gcloud auth application-default print-access-token
```

*Priya:* Do I repeat that login after we deploy?

*Tomás:* No. On Google Cloud, for example Compute Engine, GKE or Cloud Run, the client automatically uses the service account attached to the workload.

*Priya:* The second command printed a token, but my request came back with HTTP 403.

*Tomás:* A working ADC setup isn't the same as having permission. The gateway at `claude.googleapis.com` checks your Google Cloud credentials, then checks that you hold the IAM permission the request needs. When you don't, Google Cloud returns a 403. You get permissions through IAM roles.

*Priya:* And Anthropic's part?

*Tomás:* It comes after those two checks. The gateway forwards the request, and Anthropic validates it.